Mixpanel's role among Anthropic's tracing partners is to take Claude OTel traces and tie them to your users. OTel is short for OpenTelemetry, a vendor-neutral standard in which a trace is the full record of one request. The Claude API and the Anthropic SDK can trace Messages API requests, tool uses and Managed Agents sessions, and Mixpanel is one of 19 named platforms that receive such traces over the OpenTelemetry Protocol (OTLP).